**Can I manage Claude Enterprise groups from code?**

*Our teams reshuffle every quarter and clicking through settings is getting old. Can a script build the groups and fill them, or can it only look?*

A script can do the writing too. Give your Enterprise Admin API key the `write:rbac_groups` scope, and the Admin API lets it create groups, rename them, delete them, and add or remove members. If the script also lists groups or their members, those `GET` calls use `read:rbac_groups`.

Group endpoints are available to Claude Enterprise (claude.ai) organizations and not to Claude Console ones. One kind of group stays out of reach even with the write scope: a group provisioned by your identity provider, marked `source_type: "scim"`, whose name and membership that provider owns.